Every Friday, Noor types a dozen questions into her team's internal policy bot, skims what Claude says, and reports that it "feels better" or "feels worse." When an answer is wrong, nobody on her product team can say whether the lookup step or the system as a whole is at fault.

Her bot is a Retrieval Augmented Generation (RAG) system, where Claude answers using the company's documents, and her Friday ritual is a "vibes"-based eval. The Claude Cookbook RAG guide that Anthropic published on July 2, 2024 builds an evaluation suite that goes beyond this. It measures two things independently of each other: the retrieval pipeline and end-to-end performance. The suite is built right after the basic system. Noor should plan for the cost, since these evaluations can take a while and a full run may hit rate limits depending on usage tier.